**Troubleshooting: Claude Code usage rises while the session sits idle**

*Symptom:* A Claude Code session has been open for hours, you have typed little, and plan usage is far higher than expected.

*Background:* Claude reads the whole conversation on every request, and every batch of tool results begins another request. Prompt caching lets Claude Code re-read that history at the cached token rate, but a one-line question in an all-day session still draws usage for the entire conversation. After a break longer than the cache lifetime, the next request misses the cache and reprocesses everything. Anything that starts a turn during idle time pays for this full read.

*Check each trigger:*

- **Scheduled tasks.** A session-scoped scheduled task keeps firing on its interval while you are idle, reading the full context each time.
- **Background command check-ins.** The message `Background command "<description>" is still running` means Claude is checking a background command that went quiet while you were away from the terminal. Check-ins on a subagent's commands happen without this message. Stop the command from `/tasks` to end them. When the message is showing, a reply to Claude ends the check-ins and leaves the command running.
- **Cross-session messages.** A message from another of your sessions arrives as a new turn when this session is idle. Set `crossSessionInbound` to `hold` to keep such messages from being delivered.
- **Goal check-ins.** When background work keeps an active goal waiting, Claude Code asks Claude to check on it, up to three times per goal between your prompts. Set `CLAUDE_CODE_GOAL_CHECKIN_MINUTES` to `0` to disable this.

Each check-in and each delivered message reads the full context.